Daniel leads the team that is about to release a fitness studio's Zoom integration to paying members. His manager asks what must be checked before launch, and he wants a complete list to work from.

The "Before Going Live" checklist in the testing and development guide of the Zoom plugin, a partner-built Claude plugin in Anthropic's knowledge-work-plugins repository, has eight items:

1. Test the OAuth flow end-to-end.
2. Verify webhook signature validation.
3. Test with multiple user types (host, participant, admin).
4. Handle rate limiting gracefully.
5. Test error scenarios (invalid tokens, network failures).
6. Verify recording download permissions.
7. Test the SDK on all target platforms.
8. Load test with the expected user volume.

Together these cover sign-in, incoming event notifications, roles, failures, recordings, platforms and traffic. Daniel can assign each item to someone and tick it off before release.